A data engineer named Tunde wants his coding assistant to keep its reading within the folders it is working in, even when he runs it with fewer approval stops. After an update he sees more questions about shell commands, and a few commands are turned down outright.

In Claude Code, the setting involved is `permissions.blockReadsOutsideWorkingDirectories`, and version 2.1.327 made it stricter. In two permission modes, bypass and auto, the setting now asks about more Bash commands. In auto mode it also denies some of them.

A second change concerns deny rules. When a Bash command names a path that falls under a Read or Edit deny rule, the setting now refuses more such commands, where it used to ask. If Tunde has a Read deny rule on a folder, a shell command naming a path inside it may be refused in 2.1.327 with no question put to him.